**Typecheck failure when narrowing on `"conversation_reset"` (TypeScript Agent SDK)**

A project with `skipLibCheck` turned off could not compile the following narrowing on releases that predate Claude Code v2.1.203:

```typescript
message.type === "conversation_reset"
```

The cause was a missing declaration: the `SDKMessage` type pointed to a type that the published typings of the Claude Agent SDK left undeclared. From v2.1.203 onward the typings include it. SDK versions track the bundled Claude Code version, so use an SDK release with that patch number or later. The once-missing type is `SDKConversationResetMessage`.